**Anthropic Sandbox Runtime on macOS, Linux and Windows: a comparison**

Anthropic Sandbox Runtime (`srt`) enforces its restrictions with operating-system primitives that cover the entire process tree. Each platform supplies a different primitive and a different channel to the proxy servers that filter network traffic on the host.

| Platform | Enforcement mechanism | Route to the proxies |
|---|---|---|
| macOS | `sandbox-exec` with dynamically generated Seatbelt profiles | One specific localhost port |
| Linux | bubblewrap, for containerization with network namespace isolation | Unix domain sockets bind-mounted into the sandbox |
| Windows | A dedicated `srt-sandbox` local user account | Loopback to the proxy port range |

On macOS, the Seatbelt profile permits communication with that single localhost port, and the proxies listen there.

Linux takes the network namespace away from the sandboxed process entirely. With it gone, every request has to travel through the filesystem, over a Unix domain socket, to the proxies on the host.

Windows combines several controls around the `srt-sandbox` account: an egress fence built on the Windows Filtering Platform (WFP) and keyed on the account's security identifier (SID), a write-restricted token, and explicit access control entries (ACEs) on the working tree. The WFP filter set is machine-wide. It blocks outbound connections from processes running as `srt-sandbox`, with an exception for loopback to the port range inside which the proxies listen.

The Windows filters have two stated gaps. They do not follow a sandboxed process that puts a different token on a thread before it creates a socket, and they do not follow traffic that a system service carries on the process's behalf.